**Q: How can a Claude upgrade save money on really hard tasks? I'd expect hard work to stay expensive whatever the version.**

Failed attempts are billed too, so solving a larger share of tasks lowers the cost of each solved one. Where older models mostly fail, the pass rate decides the saving. Anthropic's Terminal-Bench 3 runs, all at `high` effort, show it:

| Model | Tasks solved | Cost per solved task |
| --- | --- | --- |
| Claude Opus 4.7 | 7% | $183 USD |
| Claude Opus 4.8 | 15% | $63 USD |
| Claude Opus 5 | 41% | $28 USD |

The step from Opus 4.8 to Opus 5 alone is a 56% saving per solved task.